The short symbol `:auto` is enough to set the service tier on a Claude API message request from Ruby:

```ruby
anthropic = Anthropic::Client.new
anthropic.messages.create(
  max_tokens: 1024,
  messages: [{role: "user", content: "Write a haiku."}],
  model: :"claude-opus-5-6",
  service_tier: :auto
)
```

A Sorbet project may also want tagged type information on that value. The Anthropic Ruby SDK has an enum constant for this, which is `:auto` at runtime while `T.reveal_type` displays it as `T.all(Anthropic::MessageCreateParams::ServiceTier, Symbol)`. That constant is `Anthropic::MessageCreateParams::ServiceTier::AUTO`.